Collections and indexes of video have the tools `create_collection`, `create_index` and `aggregate_index`. Alongside them, the same tool list carries `create_event` and a group of names built on `rtstream`, namely `connect_rtstream`, `create_rtstream_index`, `create_rtstream_alert` and `export_rtstream_recording`. All eight belong to the VideoDB connector listed in the Claude marketplace.